**Ways to limit the GitLab connector in Claude Tag**

The Claude Tag GitLab connector does not have to be on everywhere. Three options narrow it:

- Add it from a bundle's page under **What's in it**, which applies it to only the channels that bundle covers.
- Connect it from the page of a single workspace or channel, which applies it to that place.
- Restrict it on GitLab's page so that only some channels use it.